`@anthropic-ai/claude-agent-sdk` supplies two imports for the Claude Agent SDK's TypeScript example of handling clarifying questions: the `query` function and the `PermissionResult` type. Terminal input is read with `readline/promises`. The final output is printed inside the `for await` loop over `query()`, whenever a message has a `result` field.

```typescript
import { query } from "@anthropic-ai/claude-agent-sdk";
import type { PermissionResult } from "@anthropic-ai/claude-agent-sdk";
import * as readline from "readline/promises";

for await (const message of query({
  prompt: "Help me decide on the tech stack for a new mobile app",
  options: {
    // canUseTool callback goes here
  }
})) {
  if ("result" in message) console.log(message.result);
}
```